The mandatory fraud triggers in section 5.2 of the made-up Acme Insurance manual are checked in step 9.9 of the desk_agent eval's procedure (anthropics/claude-cookbooks), but only two can be decided from a desk file. One is the Watch List trigger. The other is the theft or fire total loss trigger: a theft or fire loss that step 9.5 tests as a total loss, with ACV (the vehicle value computed in 9.5) above $25,000. The owner-give-up trigger applies only to a stolen vehicle that has been recovered. A repossession notice alone is the 1-point financial distress indicator, not a trigger.